**What `Bash(* --version)` matches**

In the Claude Code permission rule `Bash(* --version)`, the leading `*` takes the place of the program, so any program matches. Since the wildcard also spans spaces, the match extends to longer command lines that end in `--version`. The flag itself is literal text, which is why `node -v` isn't matched.

```
matches:        node --version
matches:        bash -c 'echo hi' --version
doesn't match:  node -v
```